Binder Gauntlet, a skill in Anthropic's `anthropics/life-sciences` repository for designing de novo miniprotein binders, has a guide that summarises the skill's `rubric.md`. One criterion concerns screening. In a good run, each design kept in the final panel has passed at least two structure-prediction programs and a pose-agreement check, which tests whether the programs agree on how the binder sits. The report shows the numbers per design and per predictor. The guide's stated reason is that "A panel screened on one predictor inherits that predictor's blind spots."